**Rollout tools for Claude Desktop on AWS, Google Cloud, and Microsoft Foundry**

Claude Desktop on AWS, Google Cloud, and Microsoft Foundry comes with three rollout options for IT teams: per-user SSO, MDM policy templates, and an offline installer. SSO stands for single sign-on, and MDM stands for mobile device management. Anthropic listed these options on June 22, 2026, in announcing the beta of the full app, which brings chat, Claude Cowork, and Claude Code together for organizations that use those cloud providers.